**Q: I'm new to Claude Tag. Does PR Steward automatically pick up the credentials I saved in a bundle?**

It doesn't. PR Steward has a switch of its own on each bundle, and it receives that bundle's credentials only when the switch is on. A bundle is a named set of access, such as connectors and allowed domains, that you create in Claude Tag on claude.ai. To change the setting, open **Organization settings > Claude Tag**, go to the **Bundles** tab under **Claude's access**, open the bundle, and turn on the PR Steward switch under **Where it applies**. Leave it off for any bundle whose credentials PR Steward shouldn't have.